While writing setup notes for a library's book club discussion agent, a developer gets stuck on the step for choosing where stored data lives. The agent uses Claude Managed Agents on Claude Platform on AWS, and there seems to be nothing to choose.

That step can be deleted. Data residency is stable on Claude Platform on AWS, but workspace geo, the setting for where data is stored at rest and where endpoint processing such as code execution happens, is not configurable there. Managed Agents sessions on this platform run with an effective workspace geo of `"us"`, currently the only workspace geo available.

The other half of data residency stays adjustable. Claude Platform on AWS accepts `inference_geo` (`"us"` or `"global"`, on Claude 4.6 and later models), which controls where the model runs independently of workspace geo.